**Reaching an operator's collector through Claude Code's `$.telemetry`**

An operator may have configured a telemetry collector, and entries meant for it take a separate path through Claude Code's built-in `telemetry` mod: they are handed on beneath it unchanged, whoever the caller is. Entries with no stated destination go to `anthropic`, which is the default and belongs to the mod itself. The value that picks between the two never appears in a recorded row. That value is the entry's `to` field, set to `collector` for the operator's collector or left as `anthropic`.